Anthropic's On-Call Kit, hosted on GitHub as anthropics/oncall-kit, is provided AS IS. Its README states that issues and pull requests on the repository are not monitored. For that reason, there is no guarantee that bugs will be fixed or that requested features will be implemented. The README also labels the kit a reference implementation that is not maintained and not accepting contributions.